# Decision guide: which Claude Code idle timer covers your connection?

Claude Code aborts quiet streaming responses with several timers. The first-byte deadline waits for response headers, the byte-level watchdog waits for any bytes, the event-level watchdog waits for parsed response events, and the body idle timeout waits for bytes while also counting the wait for headers. When a stream is aborted, start from how you connect.

**Any provider.** The event-level watchdog is always a candidate. It runs everywhere and defaults to 300 seconds.

**Direct Anthropic API or Claude Platform on AWS.** The first-byte deadline and byte-level watchdog both run. An HTTPS proxy in the path doesn't remove the deadline. The 5-minute body idle timeout doesn't cover these two providers unless `API_FORCE_IDLE_TIMEOUT` changes that.

**Either of those routed through a gateway.** Once `ANTHROPIC_BASE_URL` or `ANTHROPIC_AWS_BASE_URL` sends traffic to a gateway, the first-byte deadline stops applying. The byte-level watchdog does cover gateway connections, a custom `ANTHROPIC_BASE_URL` included.

**Claude apps gateway session.** The first-byte deadline is opt-in here; set `CLAUDE_STREAM_FIRST_BYTE_TIMEOUT_MS` to turn it on.

**Amazon Bedrock.** One variable decides the outcome:

```bash
export CLAUDE_ENABLE_BYTE_WATCHDOG_BEDROCK=1
```

With it, the first-byte deadline runs, the byte-level watchdog runs on `vnd.amazon.eventstream` responses, and the body idle timeout doesn't by default. Without it, the first two are off and the body idle timeout applies.

**Google Cloud's Agent Platform or Microsoft Foundry.** Rule out the first-byte deadline and the byte-level watchdog, because neither runs there. That leaves the event-level watchdog and, unless `API_FORCE_IDLE_TIMEOUT` turns it off, the body idle timeout.